**Q: I'm testing local changes to a plugin that my company also ships. I loaded my version with `--plugin-dir`, but Claude Code says my copy was ignored. I thought a local copy always wins?**

It doesn't win when your organization requires the plugin. The message `--plugin-dir copy of "<name>" ignored: your organization requires its own copy` means that Claude Code skipped the plugin you loaded with `--plugin-dir` because the organization requires its own copy of it.

You can still load your version alongside the required one. Change the `name` field in your copy's manifest, and Claude Code can load your copy too. Renaming adds your copy; the organization's requirement for its own copy still stands.